When an MDM profile enables skill scanning but a device running Claude Desktop on third-party (3P) doesn't follow it, check how the device is managed. Devices under the Enterprise Admin Console or a bootstrap server ignore the MDM profile's value for this setting. Skill scanning checks user-added skills and plugins for malicious content, and changes to it apply without a relaunch at the next configuration check. In either the MDM profile or the bootstrap response, the way to turn it on is setting `skillScanningEnabled` to `true`.